Minor redlines in one review pass are likely to be enough for a non-disclosure agreement whose problems need a lawyer's attention but are not fundamental. To make that possible, the specific issues are flagged and handed to counsel. This is the routing for the YELLOW (counsel review needed) classification, as written in the triage-nda skill that Anthropic ships in the legal plugin of its knowledge-work-plugins repository on GitHub.